**Analysis features of the Datarails FinanceOS connector**

Datarails FinanceOS is a read-only connector that gives Claude access to a company's consolidated financial data. Among the tasks its listing describes, three concern analysis. Users can discover the business metrics their organization has defined and check the health of those metrics. They can aggregate and filter raw finance tables. They can also profile data quality. All of this is requested by asking Claude questions in plain language.